**Q: Three MCP servers and an authorization server sit behind a Claude Enterprise MCP tunnel that we just archived as compromised. Do those servers need any credential changes?**

Yes, all four of them. For each server that the tunnel routes to, rotate the OAuth tokens and secrets that the server issued. An authorization server counts when the tunnel routes to it, so don't stop at the three MCP servers.

This rotation is separate from revoking the tunnel's own setup tokens and connect tokens, which an Owner does on the **Tunnels** page. An intruder who holds the connect token and a certificate's private key can run a proxy that Anthropic trusts and read your requests. The rotation comes during the investigation, after you contact your Anthropic account team and before you review the logs.